A budget coordinator at a nonprofit asks how often staff members' Claude spending counters go back to zero, and whether she can pick a weekly window. The developer beside her, Samir, has hard-coded a check that crashes unless the window is a month.

In the Claude Enterprise Admin API, in public beta for Enterprise plans with usage credits enabled, a spend limit's `period` is the recurring window over which the limit is enforced and spend resets. Its only value today is `"monthly"`, so a weekly window isn't available.

```json
"period": "monthly"
```

Samir's check is too strict, though. `period` is an open string, and additional values may be added in the future. His client should treat an unknown value as opaque and fall through rather than fail.